# Briefing: Cost and Time Results from Claude in Notion

**Subject.** Figures reported in Anthropic's case study of Notion, the collaborative AI workspace whose AI features run on Claude.

**The features involved.** Claude powers three tools that Notion users rely on daily. Enterprise Search takes questions about anything in a workspace and answers from the whole knowledge base and connected apps. AI Writer assists with creating and refining content. Autofill fills in database fields automatically. According to co-founder Simon Last, Notion's retrieval system is integrated throughout the platform, "including in our writing assistance."

**Results for Notion's customers.**
- Osaka Gas estimates that time spent searching for information has fallen by 35%.
- Remote saves an estimated 10 minutes per search across 300 daily queries.
- dbt Labs saves over $35k annually because it no longer needs separate AI tools.

The Osaka Gas and Remote figures are both estimates.

**Results for Notion itself.** On the infrastructure side, prompt caching cut Notion's costs by 90% and reduced latency by up to 85%. Last said: "Prompt caching makes Notion AI faster and cheaper, all while maintaining quality. This enables us to create a more responsive user experience for our customers."

**Model cost.** Price also figured in a model decision. Sarah Sachs, AI Lead Engineer at Notion, said Opus 4.6 excels at interpreting what users actually want and produces shareable content on the first try. She added: "Combined with its speed, token efficiency, and surprisingly low cost, it's the first time we're making Opus available in Notion Agent."